A spreadsheet saved as .xlsx needs an extra step that the same data saved as .csv does not. The .xlsx file is binary, like .docx, and has to become text or PDF before it is sent to Claude as a document. The .csv file is plain text, like .txt and .md, and can be used directly once it has been uploaded to the Files API as `text/plain` and cited by its `file_id`. These rules describe what the Messages API's `document` blocks accept.